**Fallback credit retries sent from network-limited sandboxes**

Code that runs inside a sandbox with limited networking can't redeem a fallback credit token. Ordinarily that token, available in the `fallback-credit-2026-07-01` beta, spares a refused Claude request a second caching charge when it is retried on another model. From this kind of sandbox, the way to proceed is a retry with the token left off. Including it produces a 400 `invalid_request_error` whose message names the cause:

```text
fallback_credit_token: cannot be redeemed from a sandbox with restricted network access; retry without it
```